**Claude answered with a `tool_use` block. How do I actually run that tool on my MCP server from Python?**

Pass the block's name and input to `call_tool` on your connected MCP Python SDK `Client`. A `tool_use` block is Claude's request to run a tool, and a single Messages API response can contain several of them:

```python
for tool_use in (content for content in response.content if content.type == "tool_use"):
    result = await client.call_tool(tool_use.name, tool_use.input)
```

`call_tool` validates the result against the declared schema. The `result` uses MCP content blocks, so convert it to Messages API blocks before returning it to Claude in a `tool_result` whose `tool_use_id` is `tool_use.id`. The Python "Build an MCP client" tutorial (SDK 2.4.0 or higher) also catches `MCPError` around this call.